**What's `bucket_label_value` for, and should I re-fetch it in case it rotates?**

It does not rotate. `bucket_label_value` is a string on the `BetaGoogleManagedDataControls` object, which is the Claude API's beta record of a user profile's key and bucket settings for Claude on Google Cloud's Agent Platform. It gives the label value that every bucket set up for that profile must have, and it never changes. If the profile has a bucket for `us` and another for `eu`, both need this same value. You can read it from the response of `GET /v1/user_profiles/{user_profile_id}/providers/google/data_controls`, sending `google-managed-data-controls-2026-09-01` in the `anthropic-beta` header.